**`spend_limits().increase_requests()`: list and retrieve**

`client.organization().spend_limits().increase_requests()` in the Anthropic Rust SDK reads spend limit increase requests with two methods. `list(IncreaseRequestListParams)` calls `GET /v1/organizations/spend_limit_increase_requests` and returns `Page<SpendLimitIncreaseRequest>`. `retrieve(IncreaseRequestRetrieveParams)` calls `GET /v1/organizations/spend_limit_increase_requests/{spend_limit_increase_request_id}` and returns one `SpendLimitIncreaseRequest`. Although the Rust accessor chain passes through `spend_limits()`, the URL does not: `spend_limit_increase_requests` sits directly under `/v1/organizations`.

```rust
// params: IncreaseRequestListParams
client.organization().spend_limits().increase_requests().list(params).await;
```